If you run the tunnel stack for a Claude Enterprise MCP tunnel and a setup or connect token has leaked, your share of the response is every step that isn't assigned to the Owner. The remaining steps need someone who holds the Owner or Primary Owner role. That person signs in to claude.ai, visits https://claude.ai/admin-settings/tunnels, and opens the affected tunnel from the list that the menus call **Organization settings > Tunnels**.